**Q: I inherited a payments module from someone who left, and I don't want to touch it until I understand it. Can Claude Code explain it to me?**

It can. Ask Claude Code in ordinary language about the module, function, or subsystem you need to understand:

```
> walk me through how the payment retry logic works
```

Claude Code locates the relevant files, reads the implementation, and explains the control flow in plain language. The explanation covers entry points, decision branches, edge cases, and how the code connects to the rest of the system. When you need more depth, ask follow-up questions such as "where does X get set." The same approach helps when you're reviewing an unfamiliar area before making changes.